**Notebook session: first Claude Tag reads from the Python SDK**

These notes follow an administrator exploring the Claude Tag API, which is in beta under the header `experimental-claude-tag-2026-10-21` and is limited to Claude Enterprise organizations. The Enterprise Admin API key is in the `ANTHROPIC_API_KEY` environment variable.

**Where things live.** The Python SDK exposes two Slack resources: `client.beta.organization.claude_tag.slack_channels` and `client.beta.organization.claude_tag.slack_workspaces`.

**Getting IDs.** The administrator starts with IDs copied from Slack, which the Get requests don't take. Get Slack Channel expects a `slch_` ID and Get Slack Workspace expects a `slws_` ID. Those come from an earlier step: filtering List Slack Channels or List Slack Workspaces by Slack's own IDs and taking the API ID from the result.

**Cell 1: the workspace's instructions.**

```python
client = anthropic.Anthropic()

workspace = client.beta.organization.claude_tag.slack_workspaces.retrieve(
    "slws_011CZkZnWa7xPc3uJfZe5LgT"
)

print(workspace.settings.instructions)
```

**Cell 2: a channel's `enabled` setting.**

```python
client = anthropic.Anthropic()

channel = client.beta.organization.claude_tag.slack_channels.retrieve(
    "slch_011CZkZmRt4vNq8sHbYw2KdX"
)

print(channel.settings.enabled)
```

**Margin note on cell 2.** The call passes only the ID and leaves out `include_inherited`, so it reports what is stored on this channel. A setting that the channel inherits is `null` in the JSON of such a response. The printed value therefore can't always say whether Claude is on there, and that question needs a read of what applies in the channel.